Before an application server can ask Claude for help with a question like "What repositories do I have?", it has to know which tools are available, since Claude receives the tools along with the query. In an application using the Model Context Protocol (MCP), the server gets them through its MCP client, the bridge to the MCP server. The client obtains the tools with a ListToolsRequest, answered by a ListToolsResult, and the server sends Claude the query plus those tools.